A developer who needs the base URL and the list of endpoints for Zoom users can find both in one file on GitHub. The base URL given there is `https://api.zoom.us/v2`, and the list mirrors the OpenAPI document that Zoom API Hub serves at https://developers.zoom.us/api-hub/users/methods/endpoints.json. This inventory ships with the partner-built Zoom plugin for Claude in the repository anthropics/knowledge-work-plugins. Its title is "Zoom Users API", and its path within the plugin is `skills/rest-api/references/users.md`.